A user checking which hookify rules exist and which are switched on gets a summary table and then a short entry per rule. The table is titled "Configured Hookify Rules" and begins like this:

```
| Name | Enabled | Event | Pattern | File |
|---|---|---|---|---|
| warn-dangerous-rm | ✅ Yes | bash | rm\s+-rf | hookify.dangerous-rm.local.md |
```

Beneath it, a total counts the rules and separates enabled from disabled ones. The per-rule entries then repeat the event and pattern and add the message, status and file path. This layout is specified by the `/hookify:list` command of the hookify plugin in Anthropic's claude-plugins-official repository.